Franchise owners of a climbing gym brand want a daily membership summary, and the developer is staring at a blank prompt, unsure what to include or where to put it.

Anthropic's example prompts for consistent Claude output combine three parts in the user turn: a role, a task and a format specification. The sales example opens with "You're an insightful Sales Intelligence AI. Generate today's sales report." It continues with "Structure the report like this:" and an XML template. The customer-feedback example likewise names a role ("You're a Customer Insights AI"), asks for an analysis and lists JSON keys.

Adapted for the gym, the user turn reads:

```text
You're a Membership Insights AI. Generate today's membership summary.

Structure the summary like this:

<summary>
    <metric name="new_members">0</metric>
    <metric name="total_revenue">$0.00</metric>
</summary>
```

The first line holds the role and the task, and the template defines the format.